**A Claude Tag connection that is still in its bundle but has stopped working**

A gateway connection can remain listed in its bundle while Claude, in Claude Tag, answers with "request blocked: this credential's audience isn't registered as a gateway for this organization". This is the state a connection is left in once its gateway has been taken out, and it lasts until someone registers the gateway again. The cutoff is immediate. It follows from clicking **Remove** in the gateway's row of the **Gateways** table under Federated agent access and confirming with **Remove gateway**.